**How to Send a First Python Request to Claude Models on Google Cloud (Google managed)**

These steps call Claude Opus 5.6 with the Anthropic Python SDK on Claude Models on Google Cloud (Google managed), the offering that Google operates within Agent Platform.

1. Install the SDK with its Vertex extra, which supplies the `AnthropicVertex` client:

   ```bash
   pip install -U "anthropic[vertex]"
   ```

   The matching installs elsewhere are `npm install @anthropic-ai/vertex-sdk` for TypeScript and `dotnet add package Anthropic.Vertex` for C#.

2. Give the client Google Cloud credentials. It authenticates with Application Default Credentials, and setting those up might take this command:

   ```bash
   gcloud auth application-default login
   ```

3. Confirm that the project may call Claude Opus 5.6. It needs data sharing turned on or zero data retention approved for that model, and without either the call fails with a 403 error.

4. Create the client with your project ID and the region `global`, which selects the global endpoint, and send a message:

   ```python
   from anthropic import AnthropicVertex

   project_id = "MY_PROJECT_ID"
   region = "global"

   client = AnthropicVertex(project_id=project_id, region=region)

   message = client.messages.create(
       model="claude-opus-5-6",
       max_tokens=1024,
       messages=[
           {
               "role": "user",
               "content": "Hey Claude!",
           }
       ],
   )
   print(message)
   ```

The call passes `model` as an ordinary argument and never mentions a version. The SDK takes care of both details for this platform: it places the `model` value in the endpoint URL, and it fills in `anthropic_version` with the same API version that it uses when talking to the Claude API.